**Giving SubQuestionQueryEngine its data sources**

LlamaIndex's `SubQuestionQueryEngine`, which splits complex queries into sub-questions, receives its sources as named, described tools. In the Claude Cookbook's Python recipe of March 1, 2024 (LLM: Claude Opus 5.5), the query engines `lyft_engine` and `uber_engine` become `lyft_10k` and `uber_10k`. The wrapping classes are `QueryEngineTool` and `ToolMetadata`.

```python
from llama_index.core.tools import QueryEngineTool, ToolMetadata

query_engine_tools = [
    QueryEngineTool(
        query_engine=lyft_engine,
        metadata=ToolMetadata(
            name="lyft_10k", description="Provides information about Lyft financials for year 2021"
        ),
    ),
    QueryEngineTool(
        query_engine=uber_engine,
        metadata=ToolMetadata(
            name="uber_10k", description="Provides information about Uber financials for year 2021"
        ),
    ),
]
```